**Decision guide: take over or start again after a refusal with Resumable Messages**

A Claude API request that enables Resumable Messages (beta, header `resumption-2026-10-08`) can be refused in the middle of a turn. When `stop_details.resumption.type` is `available_on_other_model`, you can retry on another model with the resumption token. What you put in `messages` selects one of two behaviors.

| Contents of `messages` | Result | Your follow-up |
| --- | --- | --- |
| Ends in all the turn's complete blocks, including the refused response's | The other model takes over | Expect a `fallback` block first, and add the new `content` to the same `assistant` message |
| Holds none of those blocks | The other model starts again | Discard the blocks, and send `container` as the turn's first request did |

**Choose takeover** when you want the turn's finished blocks to stay part of the `assistant` message.

**Choose a fresh start** when you want to discard those blocks. Server tools can run again on this path, so plan for repeated runs.

**When no block completed** before the refusal, the choice is made for you: the other model starts again, under the same rules as a fresh start.

Several rules hold on both paths. The incomplete block never reaches the other model, so delete it from your display. The retry may change `resumption` plus any field that a fallback credit retry may change, meaning the "Can change" and "Can be removed, not added" fields. For a conversation on a message thread, send the whole conversation, using a new create request or omitting `thread`.